An auction house's developer is filling in a config file that describes each system Claude should call from Slack, and every entry needs a kind. In the Claude Tag API, a beta for Claude Enterprise organizations only, a Bundle credential's type is chosen by the secret in hand.

The shipping quote service wants a token in an HTTP header, which makes it `bearer`; an API key sent in a header is the same type. The old consignor database logs in with a username and password, so it is `basic`. Lot photos sit behind a Google Cloud service account, and its key file is `gcp_service_account_key`. The bidder platform supplied a private key for the OAuth 2.0 JSON Web Token (JWT) bearer flow, which is `oauth2_jwt_bearer`. A service with an OAuth sign-in or client secret instead needs a connector added in claude.ai.